A runbook step shows its label text, but the text isn't clickable and the address behind it is gone. For a Claude Code `claude-cli://` deep link, this happens when the platform displaying it doesn't allow custom URL schemes: some Markdown renderers keep `http` and `https` links and strip the rest. GitHub behaves this way, so `[label](claude-cli://...)` in a GitHub wiki, pull request, issue, or README comes out as the plain word `label`.